Every container looks fine on the dashboard of a property management firm, yet Claude's attempts to read maintenance tickets from the internal system all fail. The only recent change was a new server certificate that an engineer issued and deployed untested.

This symptom fits an untrusted certificate on an MCP tunnel in Claude Enterprise that uses your own certificates. The tunnel's proxy can't detect a server certificate that the tunnel doesn't trust, so the tunnel stack appears healthy while each request fails.

For that reason, every server certificate you issue should be checked before deployment. The engineer first has an Owner confirm that the certificate authority (CA) is active under **Certificates** on the tunnel's page in claude.ai. Then, with OpenSSL 3, the engineer confirms three results: the certificate verifies against `ca.crt`, it covers each route's hostname, and `tls.key` matches `tls.crt` with no passphrase prompt.